**Why a separate Azure Subscription is needed for covered models**

Creating and using a separate Azure Subscription is the step an organization with Zero Data Retention must take to reach Anthropic's covered models on Azure. These are Mythos-class models and other designated models, whose prompts and outputs are kept for 30 days under a policy effective June 9, 2026. The extra subscription is necessary because the subscription is the unit at which retention is set for Claude in Azure Foundry.